**I've set `CLAUDE_CODE_ADDITIONAL_DIRECTORIES_CLAUDE_MD` and added a directory with `--add-dir`. Exactly which files does Claude Code pull from it? Some of its rules seem to be missing.**

With that variable set, Claude Code loads these memory files from the additional directory:

- `CLAUDE.md`
- `.claude/CLAUDE.md`
- `CLAUDE.local.md`
- `.claude/rules/*.md`

Check whether your missing rules have a `paths` field. That frontmatter field scopes a rule to files matching certain patterns, and rules that set it are excluded when loading from an additional directory.

One more condition affects the personal notes file: if you exclude `local` from the `--setting-sources` flag, the additional directory's `CLAUDE.local.md` is skipped.